**Can I run EFS onboarding entirely from the Claude Console?**

*I'd love to avoid scripts. Which parts of Enterprise Frontier Safeguards might push me to the API anyway?*

Plan on the API in three places when you offer Enterprise Frontier Safeguards (EFS) to customers. The eligibility list is the first: the Claude Console has no download for it, so you fetch it with the API.

The second comes up if the **Eligibility list version** control is missing. The Console then can't record a list match, and a customer you found on the list has to be marked through the API.

The third is creating the customer's user profile. If you don't see **Add user profile** in the Console, create the profile with the API.